**Experienced with prompt injection, new to this product. How does the `auto` check treat content the agent picks up along the way?**

It reads that content without counting it as your intent. In Claude Managed Agents (beta), the server's `auto` evaluation takes intent from `user.message` events. Tool results, fetched webpages, MCP server responses, and messages between session threads don't qualify, but they are part of the session and can influence a later decision.

Conditions deserve particular attention. Suppose your `user.message` says to publish only if the tests pass. A tool result reporting a pass can count as evidence that the condition is met, so a false result can lead the server to allow the call. Use `always_ask` on a tool whose calls a person must review.